# Worked example: reminders and checks for a long Claude Code session

A developer on WSL plans an afternoon session in Claude Code with background subagents that may run for hours. She wants Claude nudged to look in on them, told when memory runs short, and she wants evidence that the You should know mod is active. Her launch looks like this:

```bash
export CLAUDE_AUTO_BACKGROUND_TASKS="1"
export CLAUDE_CODE_WORKER_CHECKIN_SCHEDULE="600,1800,3600"
export CLAUDE_CODE_WARN_MEMORY_FREE_GIB="4"
export CLAUDE_CODE_YOU_SHOULD_KNOW_DEBUG="1"
claude
```

The first two lines belong together. `CLAUDE_CODE_WORKER_CHECKIN_SCHEDULE` (v2.1.283 or later) applies when `CLAUDE_AUTO_BACKGROUND_TASKS` is `1`, and it says how long Claude Code waits before each reminder to Claude to check on background subagents that are still running. Leaving it unset produces no reminders.

Each entry is the wait before the next reminder, in whole seconds from `1` to `86400`, and the final entry repeats. Her schedule therefore gives a first reminder after 10 minutes, a second 30 minutes later, and then one every hour. A single value such as `600` would repeat every 10 minutes. Had she typed `10m`, the variable would read as unset.

The third line works on Linux and WSL from v2.1.304. Once available memory falls below 4 GiB, Claude gets a system reminder stating how much is left. The value must be plain digits, `0` or an unset variable turns the reminder off, and only the launching environment counts, since a settings `env` copy is ignored.

An hour in, no notes from the You should know mod have appeared. The fourth line (v2.1.287 or later) settles whether it is running: above the prompt she sees one line for each of the last three checks the mod made in this session.